Extending the HIPAA configuration to unified Claude, Claude Code cloud sessions and other cloud features is the job of the unified HIPAA configuration. When an organization has it turned on, the Compliance API logs the event in the feed served by `GET /v1/compliance/activities`. Note that the activity's name uses the word "full" rather than "unified": the type is `org_hipaa_full_configuration_enabled`.